**Timing question on Claude API async tools: my request is still in flight, and the background job just emitted a progress line and then finished. What do I send, and when?**

Hold the outputs until the response to that request arrives, and send them in the message after it. Both are late outputs of one call, so join them into a single `tool_result` block. Put a line break between the texts and use the `status` of the newest output:

```json
{
  "type": "tool_result",
  "tool_use_id": "toolu_01",
  "content": "Job 12: 100 tests run so far.\nJob 12: 227 passed, 1 failed: test_login",
  "status": "completed"
}
```

Had the newest output been another progress line, the status would be `running`. Joining applies to late outputs only: don't join one to the call's first running result.